**A crash when dividing the cost value**

Omar maintains a nightly Python job that converts Claude API costs to dollars. It fails with a `TypeError` on the line that divides by 100, since the value it read was text and his code assumed a number. The job reads the `cost_report` endpoint of Anthropic's Usage & Cost Admin API, where the `amount` field of each result should be handled as either a string or a number. The Claude Cookbook's approach checks `isinstance(amount, str)`, converts a string with `float(amount)`, and falls back to 0 on `ValueError` or `TypeError`. One unparsable value then doesn't end the run.

```python
amount = result.get("amount", 0)
if isinstance(amount, str):
    try:
        amount = float(amount)
    except (ValueError, TypeError):
        amount = 0
amount_usd = amount / 100
```

`result` is one entry from a time bucket's `results` list, and dividing by 100 gives US dollars.